The analyzing-financial-statements skill, a custom skill for Claude in Anthropic's claude-cookbooks repository, calculates and interprets six categories of financial measures. Five of them are groups of ratios: profitability ratios, liquidity ratios, leverage ratios, efficiency ratios and valuation ratios. The sixth category is per-share metrics. Its SKILL.md lists these under the heading "Capabilities", introduced by the words "Calculate and interpret".